**Document block with a file source**

A document block is a content block in a Claude API request with `type` set to `"document"`. It can refer to a document, such as a PDF, that was uploaded to the Files API, the part of the Claude API that stores files. Inside the block's `source`, set `type` to `"file"` and `file_id` to the ID that the upload returned. In Python the block looks like this:

```python
{
    "type": "document",
    "source": {"type": "file", "file_id": file_id},
}
```

The short ID goes in the request in place of the PDF itself.